**Flags shared by the `cma-server-admin` key commands**

`-base-url`, `-env` and `-key-file` appear on each environment key command of `cma-server-admin`, the admin CLI of self-hosted Claude Managed Agents. `-env` takes the environment's ID. With `-key-file -`, the server API key is piped in from `ANTHROPIC_API_KEY`:

```bash
echo "$ANTHROPIC_API_KEY" | ./cma-server-admin list-keys \
  -base-url http://127.0.0.1:8400 -env env_01595EKxaaTTGwwY3kyXdtbs -key-file -
```

The address shown works only while the port-forward to the server keeps running. Any other address at which you reach the server can go in `-base-url`, and then no port-forward is needed.